**Q: Nothing in the top row clears our quality floor. Try cheaper Claude tiers, or rerun with a different walk order?**

Neither will turn up savings. In a staircase walk over Claude model tier × effort, the top row is the strongest cost-plausible new-generation tier, tried at each effort level. When all of its cells miss the floor you pre-registered, the eval sits at or above the models' capability frontier. The walk also assumes that quality rises with tier at fixed effort, so weaker tiers are presumed to fail at those same efforts.

The row has done its second job as a regime test: for this workload, upgrading is a quality story and not a cost story. End the search for savings and report that finding plainly.